**Is it true that if Cardboard makes a change I don't like, I can take it back?**

Yes, that's right. In Cardboard, the AI video editor available as a plugin in the Claude marketplace, you can undo any change. Every edit also plays in the chat, so you can watch what was done in the same conversation where you asked for it. Suppose you request a different order for your clips, play the new version and decide the earlier one was better. You can undo that change and carry on from there.